A chief information officer at a drug company has two AI pilots wrapping up. One worked, one did not, and several departments want to go next. He does not want each new team to start from zero.

The final month (Days 61–90, "Scale") of the 90-day pilot roadmap in Anthropic's Enterprise AI Transformation Guide for Life Sciences addresses this in two steps.

He stands up a center of excellence and seeds it with the pilot champions and the validation practices already proven. The aim is for the second wave to start faster than the first.

He then chooses the next use cases, letting cross-functional demand from the organization's showcases guide the queue. The guide also says to "sunset anything that didn't earn its place," which settles the pilot that fell short.